**Browser sign-in and token exchange in the MCP Inspector**

The MCP Inspector finishes its OAuth flow in three steps. It opens the authorization URL in the browser, where the user signs in and consents. The authorization server then redirects to the Inspector's callback URL, carrying the authorization code. Finally, the Inspector exchanges that code for tokens, persists the tokens, and retries the original connection to the MCP server that had been refused.